**Q: I'm new to trade secret work. What does "misappropriation" mean in the ip-legal infringement-triage skill, and does it need actual theft?**

Theft is only one route. The infringement-triage skill in Anthropic's claude-for-legal repository (ip-legal plugin) describes misappropriation as acquisition by improper means, or disclosure or use in breach of duty. Citing 18 U.S.C. § 1839(6), it lists improper means as including theft, bribery, misrepresentation, breach or inducement of breach of a duty to maintain secrecy, and espionage, whether electronic or otherwise. A disclosure that breaks a duty can therefore fall within the description even when nothing was stolen. The skill tells Claude to flag how the facts cut on misappropriation, without concluding that it occurred.